A data scientist at an energy retailer has put the company's first two forecasting models into live use, and her director asks whether that makes the firm experienced with AI. The AI/ML maturity dimension of the readiness matrix in Anthropic's Enterprise AI Transformation Guide gives her a way to reply. An organization with no AI experience, doing only exploratory work, scores 1-2 ("Building foundation"). One with initial machine learning (ML) models in production scores 3-4 ("Growing capability"). One with multiple AI applications deployed scores 5-6 ("Transformation ready"). Her first production models put the retailer at 3-4, past the exploratory stage and short of the top level. That number is one of eight dimension scores, which are summed to choose a transformation path before the first few pilots.